**I'm the only developer on a small app and want to write as little plumbing as possible. What do Anthropic's official SDKs actually take off my plate?**

Quite a bit of the routine work of calling the Claude API. The official SDKs handle authentication and request formatting, and they set the authentication, `anthropic-version` and `content-type` headers. Beyond that, they provide:

- Type-safe handling of requests and responses
- Support for streaming
- Built-in retry logic and error handling
- Request timeouts and connection management

One job remains yours in a specific case. With a Developer API key scoped to the organization, you pass the `anthropic-workspace-id` header yourself, even when using an SDK.